To get a first set of lead criteria without interviewing the owner, Claude is directed to pull closed-won deals from HubSpot and paying customers from QuickBooks, write a draft, and let the owner correct it once. The sample message looks like this:

```
From your last 40 closed deals, it looks like you take on:
  Commercial, 3+ buildings, within 30 miles, jobs over about USD 2,000.
  Residential emergency calls you take but they rarely repeat.

Anything I've got wrong?
```

This approach, used only when no criteria have been set, comes from the speed-to-lead skill in Anthropic's Small Business plugin.